**How to use the telemetry added in Claude Code 2.1.274**

Claude Code 2.1.274 (September 17, 2026) extended its OpenTelemetry (OTel) output in several places. Each step below matches a question to the signal that answers it.

**1. See where managed settings came from.** Look for the `claude_code.managed_settings_resolved` event, which was new in this release. It reports the managed-settings sources and the state of the policy helper. To add redacted settings and digests to the event, set:

```bash
export OTEL_LOG_MANAGED_SETTINGS=1
```

**2. Read effort from traces.** The `claude_code.llm_request` trace span gained an `effort` attribute. It matches the `api_request` event, so the span and the event carry the same attribute.

**3. Match a response to its request.** When raw API bodies are written to a directory, the release made the files easier to follow. Replace `<dir>` with the target directory:

```bash
export OTEL_LOG_RAW_API_BODIES=file:<dir>
```

The output gained an `index.jsonl` file, and events gained `request_body_id` and `message.id` attributes. These link each response to its request file and to its message in the transcript.

**4. Attribute desktop telemetry to a user.** For Claude Desktop and Cowork, telemetry sent through a Claude apps gateway began to include `enduser.sub`. Its value is the IdP subject, meaning the subject identifier from the identity provider. The addition covered what those two apps send through the gateway.